**How do I turn on fast mode in a Claude Code cloud session, and will it stick for next time?**

Type this in the session:

```
/fast on
```

Fast mode, which trades a higher per-token price for quicker responses, then stays on for that one session. It isn't saved as your default, so you type it again in the next cloud session where you want it.

If you work in the browser at claude.ai/code, there is a second option: open the model menu on the message box and use the fast mode switch there to turn it on or off. That switch appears when your plan includes fast mode and the model you've selected supports it. Cloud sessions need Claude Code v2.1.271 or later in their environment.